Declaring an MCP server is the first of two steps when a Java developer builds an MCP-enabled agent for Claude Managed Agents (beta). The second step adds a toolset for that server, referring back to it by the same name. With the Anthropic Java SDK, the declaration uses `BetaManagedAgentsUrlMcpServerParams` and the toolset uses `BetaManagedAgentsMcpToolsetParams`; both are found in `com.anthropic.models.beta.agents`. In the fragment below, `"github"` links the two calls on `AgentCreateParams.builder()`.

```java
.addMcpServer(BetaManagedAgentsUrlMcpServerParams.builder()
    .name("github")
    .url("https://api.githubcopilot.com/mcp/")
    .build())
.addTool(BetaManagedAgentsMcpToolsetParams.builder()
    .mcpServerName("github")
    .build())
```